**Where Claude Code runs**

Claude Code, Anthropic's coding agent, is available in three kinds of places. It comes built into Claude Desktop, it runs in the terminal, and it runs in supported IDEs (integrated development environments). It is therefore not only a command-line tool. The IDE option applies to supported IDEs rather than to every editor, so a developer who wants Claude Code inside an editor needs one of the supported ones.